`archived_at` is a read-only string on `anthropic_federation_issuer`, the Anthropic Terraform provider resource that registers an external OIDC identity provider. If it is set, every rule that references the issuer rejects token exchange. A companion read-only attribute, `archived_by_actor_id`, records who archived the issuer as a tagged ID, which begins with either `user_` or `svac_`.